**The diagnosis header on cloud platforms**

The diagnosis header names the cause of the first thinking block that failed the preserved-thinking check, which on models such as Claude Fable 5.1 matches replayed thinking against the conversation that produced it. On Amazon Bedrock, Claude Platform on AWS, Google Cloud and Microsoft Foundry, whether that header is forwarded on a 200 response is up to the platform, so tooling cannot count on it there. On each of these platforms the API response is the only place where the result of the check is visible.